**`list_docs`: a direct MCP resource in Python**

`list_docs` is an example of a direct resource, a Model Context Protocol (MCP) resource with a static URI, written with the MCP Python SDK. It is registered at `docs://documents` with the MIME type `application/json`, takes no arguments, and returns the keys of `docs` (the server's documents, stored by ID) as a list of strings.

```python
@mcp.resource(
    "docs://documents",
    mime_type="application/json"
)
def list_docs() -> list[str]:
    return list(docs.keys())
```